Between two and four choices per question, and between one and four questions per call: those are the counts to plan around when a Claude Code slash command prompts its user. The range for choices is stated as a "should", with "not more" attached, while the range for questions describes what a single call can ask. Both figures apply to the AskUserQuestion tool and come from the command-development skill in Anthropic's plugin-dev plugin.